**The "Agent" tool in the Claude Agent SDK**

`"Agent"` is the name of the subagent tool in the Claude Agent SDK. The name depends on the package version: before claude-agent-sdk 0.2, the same tool was called `"Task"`. It appears under its current name in tool lists passed to `ClaudeAgentOptions` in Python, as in this setting that blocks the subagent tool along with Bash and the web tools:

```python
disallowed_tools=["Bash", "Agent", "WebSearch", "WebFetch"]
```